`<database>_upgraded` is the name that your current database receives during a restore of self-hosted Claude Managed Agents, where `<database>` stands for its original name. The swap doesn't delete it, and it stays on disk under the new name. The original name passes to the database that you loaded from the backup, so existing connection settings keep working. Plan disk space for two databases, because the current one remains until you delete it.